A wedding planner leaves a venue meeting with thirty new to-do items, plus one existing item whose details have changed. She tracks everything in ClickUp and asks whether Claude would have to handle such items one at a time.

The ClickUp connector for Claude has separate tools for single tasks and for groups of tasks. For one task, it lists `clickup_create_task`, `clickup_get_task` and `clickup_update_task`, which create, retrieve and change a task. For several at once, it lists `clickup_create_bulk_tasks` and `clickup_update_bulk_tasks`. Her thirty new items fit `clickup_create_bulk_tasks`, and the one changed item fits `clickup_update_task`. If many tasks need revising later, `clickup_update_bulk_tasks` is the tool named for that. All five appear among the tools on ClickUp's Claude marketplace listing.